**Any Go toolchain should compile the `ant` CLI, right? Mine is 1.25.**

That version is too old. Installing `ant`, Anthropic's command-line tool for the Claude API, from source requires Go 1.26.11 or later. After upgrading Go, run:

```bash
go install github.com/anthropics/anthropic-cli/v2/cmd/ant@latest
```

Note where the result lands: `go install` writes the binary to `$(go env GOPATH)/bin`. Your shell finds `ant` by name only when that directory is on `PATH`, so add it if it is missing:

```bash
export PATH="$PATH:$(go env GOPATH)/bin"
```

Then `ant --version` verifies the installation. If upgrading Go is inconvenient, the curl install script (macOS, Linux, WSL) and Homebrew (macOS) are the other two ways to install.